Omar, a freelance developer new to Claude, wanted to link his code host and didn't know where to look. He assumed he had to find and install something before any settings would exist.

The GitHub integration is built into Claude. It is managed from its own page, https://claude.ai/customize/connectors/integration-github, and that is the place to go whether or not the account has been connected yet.

Omar opens that address and selects **Connect** or **Add**, whichever is displayed for GitHub. He returns to the same page when he later wants to manage the integration. It's available on every plan, including Free. One condition applies on Team and Enterprise plans: a GitHub account can be connected only while GitHub is turned on for the organization, so a client's staff on those plans may need that setting enabled first.